**Keeping a ticket-reading agent apart from internal work**

A support agent that reads customer tickets and an agent that handles only your team's input have different trust levels. On Claude Managed Agents (beta), put them in separate workspaces and let each workload reach just its own, since access to more than one lets it act in all it can reach. The first choice for this limit is a Workload Identity Federation rule enabled solely in that workspace. The fallback is a workspace-scoped API key.